**Write tools after the write scopes are revoked**

The write tools of the remote Microsoft 365 connector stay visible in Claude Desktop on 3P after an administrator revokes the write scopes in Microsoft Entra. Calls to those tools fail, but revocation does not take them out of sessions. Removing them is a second step: the administrator blocks them in Claude Desktop by setting each one to `"blocked"` in the `toolPolicy` of the `m365` entry in `managedMcpServers`. This example covers three of the write tools:

```json
"toolPolicy": {
  "outlook_send_mail": "blocked",
  "outlook_create_event": "blocked",
  "sharepoint_upload_file": "blocked"
}
```